After a long mining run, a mobile developer notices that his bot has simply vanished from the process list. The participant next to him still has a bot process, but it no longer answers requests.

Both have the same remedy in Agent Battle, the Minecraft workshop on Claude Managed Agents in anthropics/cwc-workshops. The decision tree in its `/cwc-fix` command assigns one fix to three failures:

```bash
./setup.sh --restart
```

It applies when there is no `java` process, which means the server died. It applies when there is no `node bot.js` process, which means the bot died; the command says this often comes from a heap out-of-memory error after long runs or from being kicked by the server. It also applies when the bot's state is unreachable while its process is alive, meaning the bot hung and needs to be killed and restarted.